Suppose a user installs a Claude Code mod, a plugin that executes its own code, to hook commit or pull request attribution (`attribution.text`) or expanded skill text (`skill.prompt`). Under default settings those hooks stay idle in a guarded session. The same goes for hooks on conversation compaction (`session.compact`), on settings reads like `$.settings.read` (`settings.read`), and, starting with v2.1.328, on records headed to an OpenTelemetry collector (`telemetry.log`). What skips them is `sec-default@builtin`, the built-in guard loaded ahead of users' mods.